`betas` is an optional list of strings on `anthropic_beta_deployment` in the Anthropic Terraform provider. Its values are sent in the `anthropic-beta` header, in addition to `managed-agents-2026-04-01`, which is always sent, and the provider's own `betas`. Changing only this list updates the resource in place. If the API stops accepting a value, correct the list and run:

```shell
terraform apply -refresh=false
```